Customers have told Diego, a backend developer, that the login page felt slow last night. He wants to see how the monitoring runs went, read the numbers and open whatever was saved from a suspicious run. His team uses Checkly with Claude.

Checkly MCP, Checkly's official MCP server in the Claude marketplace, lists six tools for check results and performance:

```
list-check-results
get-check-result
list-check-stats
get-check-performance-summary
list-check-result-assets
fetch-check-result-asset
```

The names divide into three pairs. For results, `list-check-results` lists them and `get-check-result` gets a single one. For the numbers, there are `list-check-stats` and `get-check-performance-summary`. For result assets, `list-check-result-assets` lists them and `fetch-check-result-asset` fetches one. Diego's three questions each match one pair.